The owner of a bicycle parts store is happy to let Claude look up prices and parcel locations all day, but he wants the chance to say yes before anything gets purchased or changed. He asks whether looking and acting can be kept apart.

In the Shippo connector for Claude, they are. Shippo is multi-carrier shipping software, and its connector exposes read and write as separate tools. Reading goes through `shippo_read_execute_tool`, and writing goes through `shippo_write_execute_tool`. Because of this split, state-changing actions, meaning actions that alter something instead of only retrieving information, can require approval. For the store owner, the separation is what makes it possible to place an approval step on the write tool specifically, since that tool is distinct from the one used to read. Both tools operate against his own Shippo account.